# Three Tiers of Evidence in the earnings-analysis Skill

Anthropic's financial-services repository on GitHub contains a plugin called earnings-reviewer, and that plugin includes the earnings-analysis skill. Step 2 of the skill's workflow, "Gather Earnings Materials," begins once the latest reported quarter has been confirmed by searching. It instructs Claude to search for and open the actual documents for that quarter instead of relying on training data, and it sorts them into three tiers.

**Primary materials** are required. There are three of them: the earnings press release, the SEC filing (a 10-Q quarterly report or a 10-K annual report), and the transcript of the earnings call.

**Supplemental materials** are collected only if available. One is the investor presentation, a PDF of the slides that management presented during the call, which is often posted on the investor relations (IR) site next to the press release. Its usual title is "Q[X] [Year] Earnings Presentation" or "Investor Presentation." The other is a supplemental data file with detailed metrics, which some companies provide in Excel under names such as "Supplemental Financial Information" or "Investor Data Sheet."

**Reference materials** exist for comparison. The prior quarter's results support a quarter-over-quarter (QoQ) comparison, and the same quarter of the previous year, four quarters back, supports a year-over-year (YoY) comparison. Consensus estimates belong in this tier too. So do prior estimates, though only when the company was previously covered; these come from the last earnings update or initiation report and show what had been estimated for this quarter's metrics.